A junior equity research associate has drafted a post-results note on a retailer and worries that a chart shows one margin while the paragraph beside it quotes another. Anthropic's anthropics/financial-services repository on GitHub addresses this in the best-practices reference of the earnings-analysis skill, part of the earnings-reviewer plugin. Its accuracy checklist has five numerical checks to verify before an earnings update is delivered. The figures must match the company's reported results exactly. The math must check out in all calculations. Changes to estimates must be calculated correctly. The valuation math must be accurate. Finally, the charts must match the text descriptions, which is the item that catches the associate's mismatch. She can work down those five lines, comparing each reported number with the company's own figures and each chart with the sentences that describe it.